Not every settings level comes with an identifier to read. When a Terraform configuration inspects where the `enabled` or `environment_id` setting of a Slack workspace comes from, a level such as `slack_channel` carries an identifier attribute, but two of the six levels define no attributes at all. Those two are `default` and `slack_default`, whose nested schemas are empty under `sources.enabled` and `sources.environment_id` in `anthropic_beta_claude_tag_slack_workspace`, a data source of the Anthropic Terraform provider.